At very high volume, model choice changes the bill for content moderation on the Claude API sharply, so data size deserves attention during selection. For 1 billion posts a month, Anthropic estimates $180,500 USD on Claude Opus 5, the same amount on Claude Opus 4.8, and $3,610 USD on a smaller model, with the caveat that real costs might differ. That smaller option, an excellent pick for cost-conscious teams, is Claude Haiku 5.5.